**Q: Does picking a route actually change the answer, or is it just a label stuck on the ticket?**

It changes the answer, because each route is a different prompt. In the Python routing example of the Claude Cookbook's "Basic workflows" notebook (December 19, 2024), the `technical` route includes these guidelines:

```
1. Always start with "Technical Support Response:"
2. List exact steps to resolve the issue
3. Include system requirements if relevant
4. Provide workarounds for common problems
5. End with escalation path if needed
```

The recorded reply to a ticket about bulk exporting project data to Excel matched that outline. It opened with "Technical Support Response:", listed ten numbered export steps, gave system requirements, offered workarounds for timeouts and failed downloads, and closed with an escalation path. The specialist prompt that the router selects determines how the reply is structured.